Once you tell Claude to ask before using new tools or opening new sites, you don't need to repeat that choice in the same browser or app: later conversations there keep opening in **Manual**. Someone who has never selected a mode gets the default instead. The choice governs a whole conversation, and you're free to change it whenever you like. In the unified Claude experience, which joins chat and Cowork, this setting is **Permission mode**.